The Zoom Video SDK's deepest navigation paths reach the maximum depth of 5. The Windows guide in the Zoom plugin of Anthropic's knowledge-work-plugins repository lists three, each starting at `IZoomVideoSDK`:

- Enumerating cameras: `getVideoHelper()` → `getCameraList()` → `IZoomVideoSDKCameraDevice` → `getDeviceId()`
- Raw self video: `getSessionInfo()` → `getMyself()` → `GetVideoPipe()` → `subscribe(delegate)`
- Remote video display: `getSessionInfo()` → `getRemoteUsers()` → `user->GetVideoCanvas()` → `subscribeWithView()`